**Questions about Claude Code's state after a compaction**

Compaction is the step in which Claude Code summarizes the conversation history so a long session fits the context window.

**Does my output style switch off?**
No. The output style and the system prompt both still apply.

**What comes back from disk?**
Claude Code reloads four things: the project-root CLAUDE.md, unscoped rules (those without `paths:` frontmatter), auto memory, and the plan Claude wrote in plan mode.

**Is a subdirectory's CLAUDE.md reloaded too?**
Only on demand. A subdirectory's CLAUDE.md, its `.claude/rules/` files, and any rule with `paths:` frontmatter load into the conversation history when needed. Compaction can therefore summarize them away with everything else.

**Are skill descriptions restored?**
Yes, on Claude Code v2.1.304 or later. They are rebuilt from your current skills and reloaded.

**Is the git information left over from the start of the session?**
When the session started with a git status snapshot, Claude Code reads a fresh one from your repository after compacting. The refresh depends on that initial snapshot having existed.

**Does compaction stop a command running in the background?**
It does not. Background commands and background subagents carry on, and Claude Code reminds Claude which of them are still running so that Claude doesn't launch a duplicate.